**MCP config errors that the plugin's author has to fix in Claude Code**

Some failures of an MCP server bundled in a Claude Code plugin come from the plugin's own MCP configuration, specifically its `url` or its `headersHelper`. The author corrects that field, and anyone else using the plugin should send the author a report. Under `Invalid MCP server config for "<server>"` in the `/plugin` **Errors** tab, these cases read `headersHelper for MCP server '<server>' references ${user_config.*}` or `has an invalid MCP url`.